**Q: I cleared every entry from `allowedWorkspaceFolders` to lift the restriction, and now no folder is allowed. Shouldn't an empty list mean "anything goes"?**

Not after Claude Desktop v20.10192.0 (2026-12-29). For third-party (3P) deployments, that release changed how Setup and the admin console treated two lists, `allowedWorkspaceFolders` and `allowedPluginMcpServers`. When you removed the last entry from either one, the list allowed none.

To allow all, you had to pick Not set. So the two states meant opposite things: an emptied list permitted nothing, and Not set permitted everything. Choose Not set for `allowedWorkspaceFolders` to lift the restriction, and do the same for `allowedPluginMcpServers` if you want that list open too.